Session export in Claude Desktop on 3P, the desktop app configured with a third-party inference provider, saves a user's Claude Desktop data to an unencrypted zip file. That data includes items such as sessions, projects, memory, scheduled tasks, skills, and uploaded plugins. Claude Code CLI sessions aren't included. Admins turn it on with `exportEnabled` under `claudeAiImport`, which has no effect unless `enabled` is also `true`. Session export needs Claude Desktop 4.23118.0 or later on both the exporting and importing devices.